**Q: Zoom Contact Center skills: which classic scopes, and what does each one do?**

There is a read scope and a write scope, as listed in the Zoom plugin for Claude's `classic-scopes.md` reference of Zoom's classic OAuth scopes.

The read scope, `contact_center_skill:read:admin` ("View all contact center skill information"), covers Get a skill, List skills, Get a skill category, List skill categories and List user's skills.

The write scope, `contact_center_skill:write:admin` ("Manage all contact center skill information"), covers creating, updating and deleting both skills and skill categories. It is also associated with the two APIs that change which skills a user has: Assign user's skills and Unassign user's skill.